**Decision guide: will you get a Claude monthly recap, and what will it cover?**

The monthly recap is a Claude feature that shows how you work with Claude each month. According to Anthropic's changelog, it became generally available and can be opened in the iPhone and Android apps in addition to the web. Work through these questions in order.

**1. Which plan are you on?**
On Team or Enterprise, the recap is not available. On Free, Pro, Max, or Ultra, continue to the next question.

**2. Is memory turned on?**
Anthropic offers the recap on those four plans with memory turned on, so an eligible plan alone is not enough.

**3. Has the rollout reached your account?**
When Anthropic announced general availability, it noted that the recap was rolling out and might not be on every account yet. If the first two answers are favorable and you see no recap, the rollout is one possible reason.

**4. Did the work run only on your own computer?**
Such work is not included. Local Claude Code sessions are the example that Anthropic gives.

**5. Was the conversation one of the excluded kinds?**
The recap leaves out some conversations. Among them are incognito chats, conversations that used a health integration, and conversations that used your linked accounts in Personal Finance. Anthropic introduces this list with the word "including", so it names these cases without calling them the only ones.